Customers on Claude's Team and Enterprise plans have beta access to a way of working in which Claude takes related pieces of work and runs them as parallel threads. The Claude changelog refers to this as "the new Projects" and gives its status on those two plans as beta rather than general availability.